The head of sales operations asks an administrator which connected tools the sales team used in Claude last Tuesday. One salesperson moved to marketing that afternoon, and the administrator wonders whether she counts.

She does. On the Claude API's beta Get Connector Usage endpoint, an `rbac_group_id` filter matches users who held that role-based access control (RBAC) group at any point during each covered UTC day, which is called time-of-usage attribution:

```
GET /v1/organizations/analytics/connectors?date=2026-06-09&filter[]=rbac_group_id:{id}
```

The id can be the tagged form (`rbac_group_...`, as emitted in responses and by the spend-limits API) or a bare group UUID. To look at one person instead, the administrator filters on `user_id` with a tagged user id (`user_...`) as emitted in responses. Calls need a Claude Enterprise plan and an API key with the `read:analytics` scope.